Availability of Enterprise Frontier Safeguards (EFS) on Amazon Bedrock, which is in beta, depends partly on a company's agreements with Anthropic. If the company has a Business Associate Agreement (BAA) with Anthropic, its organization cannot currently get EFS on Bedrock. This limit is distinct from the rule about traffic, which says that EFS must not be used for protected health information (PHI) even under a BAA with the cloud provider.